**I set `strict: true` on every tool. Does that by itself mean Claude has to call one?**

Not by itself. `strict: true` on a tool definition turns on strict tool use, which concerns inputs matching your schema. Requiring a call is the job of `tool_choice`. Combine strict tool use with type `any`, and the Claude API guarantees both that a tool is called and that its inputs match the schema.

```python
tools = [{
    "name": "get_weather",
    "description": "Get the current weather in a given location",
    "strict": True,
    "input_schema": schema,  # your JSON Schema object
}]
tool_choice = {"type": "any"}
```

The pairing needs a model that accepts forced tool use, such as Claude Opus 5. Claude Fable 5.2 and 5.1, Mythos 5.2 and 5.1, Opus 5.6 and 5.5, and Sonnet 5.6 and 5.5 return a 400 error for `any`.